**Can I lock a Claude Platform workspace to a single end customer, so nobody sends traffic through it under the wrong identity?**

Yes, by attaching that customer's user profile to the workspace. A user profile represents one end customer and has an ID that starts with `uprof_`. To attach it, set `user_profile_id` in the Create Workspace call or the Update Workspace call.

From then on, every inference request through that workspace must carry that user profile's ID. The API rejects a request that carries a different ID, and it also rejects one that carries none. Attaching the profile therefore doesn't save you from sending the ID: your code still sends it on each request, which on the Claude API means the `anthropic-user-profile-id` header.